**"Run in background" for skills in Claude Code**

"Run in background" was an option that Claude Code 2.1.337 (December 4, 2026) added for a skill that is already running. It appeared in Desktop, cloud and Remote Control sessions, and it was not offered on third-party providers. A skill author who wanted the skill to stay in the conversation could set `background` to `false` in the skill's frontmatter:

```yaml
---
background: false
---
```